Where the programs will run guides the choice of a Model Context Protocol (MCP) transport, the channel for messages between client and server. A production deployment that puts them on separate machines needs a transport other than stdio, and each such option carries its own trade-offs. For developing and testing on a single machine, the stdio transport is a good fit.